**Questions and answers: tokens, thinking and latency on the Claude API**

**How do `max_tokens` and a task budget differ?**
Both count tokens, but they are different kinds of limit. `max_tokens` is a stop: the API enforces it on one response, and the model has no view of it. A task budget is a signal: it runs across every request in an agent loop, and the model watches it and paces its work, with no enforcement behind it.

**Is one of them enough?**
They do better as a pair. An unseen stop cuts a task off without an answer, while a signal by itself gives no protection if a call stalls.

**Thinking is off, so why did the replies get longer?**
Some models shift their reasoning into the visible text once thinking is disabled. Track output tokens alongside task time to see how much of the expected saving survives.

**Can thinking stay off while effort changes from turn to turn?**
Possibly not. The settings that turn off thinking, or only up-front thinking, may be incompatible with per-message effort, the mechanism for varying effort between user turns. Verify the combination before designing around it.

**Will disabling thinking fix the slowest one percent of tasks?**
It will not bound them. Like effort and model choice, it shortens typical tasks and p90. Bounding p99 takes limits, retries or hedges, and the right pick follows from the reason those tasks are slow, so diagnose that first.